**We moved our automated PR reviewer to Claude Opus 4.8 and recall on our benchmark dropped. Is this model just worse at catching bugs?**

Probably not. Claude Opus 4.8 is meaningfully better at finding bugs than prior models. In Anthropic's internal evals it scores higher on recall (the share of real bugs it reports) and on precision (the share of its reports that are real bugs).

A code-review harness, meaning the prompts and pipeline around the model, might still show lower recall at first if it was tuned for an earlier model. That drop is likely a harness effect rather than a capability regression. Check your review prompt for wording like "be conservative," which Claude Opus 4.8 might obey more faithfully by leaving out bugs that it did find.